**If we hook our HRIS up to Anthropic's HR plugin, `/onboarding` should be able to fill in the tools list from the person's role, right?**

Right. When an HRIS (human resources information system) connector is connected, the `/onboarding` skill tells Claude to auto-populate the tools access list based on the role. It also tells Claude to pull the new hire's details and the team org chart. The skill refers to this connector with the placeholder `~~HRIS`, and these steps apply only if the connector is available. Without it, the command still works standalone from the context and details you provide. `/onboarding` is part of the `human-resources` plugin in Anthropic's GitHub repository anthropics/knowledge-work-plugins.